**Questions and answers: adopting refusal handling with Resumable Messages**

**What does the feature cover?**
Resumable Messages on Claude Platform includes rules for refused turns. After a refusal, another model might be able to take over, either through a retry with the resumption token or through server-side fallback.

**Is it generally available?**
No. It is a beta on every platform, and requests use the header `resumption-2026-10-08`.

**Which models support it?**
The Fable models are claude-fable-5-2, claude-fable-5-1 and claude-fable-5. The Mythos models are claude-mythos-5-2, claude-mythos-5-1 and claude-mythos-5. Opus support covers claude-opus-5-6, claude-opus-5-5, claude-opus-5 and claude-opus-4-8. Sonnet support covers claude-sonnet-5-6, claude-sonnet-5-5 and claude-sonnet-5. The one Haiku model is claude-haiku-5-5.

**Can it be used outside the Claude API?**
Yes. The beta also runs on Claude Platform on AWS, Microsoft Foundry, Claude Models on Google Cloud in both the Anthropic managed and Google managed forms, Amazon Bedrock, and Amazon Bedrock (bedrock-runtime).

**Does it work with Converse on Bedrock?**
It does not. On bedrock-runtime, only InvokeModel supports it. Neither Amazon Bedrock option offers it in AWS GovCloud.

**Does every refusal allow a handoff?**
No. Check `stop_details.resumption`: `available_on_other_model` comes with a token, while `unavailable` does not. In neither case should the refused response's tool calls be run.

**Can server-side fallback handle a refusal during a tool call?**
On a request that uses server-side fallback and enables Resumable Messages, a refusal inside a tool call can fall back.